# Reference card: interface, timing and session calls of the Claude Code `diff` mod

Claude Code's `diff` mod supplies the `/diff` command, which opens and closes a pane showing the session's uncommitted changes. Mods hook the engine's events as functions `($, e, next)`. The table groups five families of the calls that this mod makes on `$`.

| Family | Calls | Count |
| --- | --- | --- |
| UI | `ui.close`, `ui.focus`, `ui.invalidate`, `ui.log`, `ui.open`, `ui.resolve`, `ui.status` | 7 |
| Session | `session.cwd`, `session.id`, `session.messages`, `session.root` | 4 |
| Clock | `clock.after`, `clock.every`, `clock.now` | 3 |
| Command | `command.register` | 1 |
| Environment | `env.get` | 1 |

Of these five families, UI is the largest, with seven functions, while the session has four and the clock has three. The command family consists of `command.register` alone. The mod registers `/diff` at `session.start`, and a session where another `/diff` is already listed leaves the plugin idle.

The environment family is a single function that reads three variables: `HOME`, `CLAUDE_CODE_SESSION_KIND` and `CLAUDE_CODE_DISABLE_FILE_CHECKPOINTING`.

To see the mod at work, load its folder with the `--plugin-dir` flag:

```sh
claude --plugin-dir /path/to/diff
```

Once Claude Code is running, enter `/diff` inside a git repository in which a file has been modified.